**Thomson Reuters on trusted AI**

Thomson Reuters, quoted on Anthropic's Claude for legal teams page, said the future of AI will be defined by whether its results can be trusted, not by where the work happens. In professional settings, the company said, trusted AI means AI grounded in authoritative content, validated for accuracy and built with security at its core. Thomson Reuters said it is leading on this through its work with Anthropic.